`{ allow: false, reason: '...' }` is an answer the ask callback can give in the Anthropic Sandbox Runtime when asked about a host no rule decided. It denies the connection and puts `reason` in the violation line in place of the generic `user denied`, so anyone reading the `<sandbox_violations>` block, a model included, learns why and what to do instead. The sandboxed client sees it as the status phrase of the `403` answering its CONNECT. Older releases read this object as an allow, so check `SandboxManager.askCallbackDenyReason` first.

```typescript
const deny = (reason: string) =>
  SandboxManager.askCallbackDenyReason
    ? { allow: false as const, reason }
    : false
```